A freight company uses Claude to work out how to load mixed pallets into containers. Each problem sets off a long stretch of reasoning. The developer has cached the packing rules and the conversation, yet the follow-up request after a hard problem often finds nothing in the cache.

Time is a likely cause. On the Claude API, tasks with long thinking can outlast the 5-minute prompt cache, so by the time Claude finishes one loading plan and the next request goes out, the cached content may be gone.

The 1-hour cache duration is the fit here, because it keeps hits across tasks with long thinking. It addresses expiry only. The developer should still plan as if any change to the thinking type, the budget or the top-level effort invalidates the whole cache.